**How do I make one API key that covers all our Claude organizations, and can I look it up again later?**

Create it on the API keys page of the parent organization console at admin.claude.com, available with centralized management (beta, Enterprise plans). The parent must have at least one Claude Enterprise organization under it. Every key made there works across every organization under the parent.

1. Select "Create key".
2. Name the key and select its scopes.
3. Select "Create". A key with `delete:compliance_user_data` asks for confirmation first, since it can permanently delete data in any of those organizations.
4. Select "Copy key".

You can't view the key again after that, so store it somewhere safe right away.